The "SCOPE MISMATCH — OUT-OF-SCOPE USE" banner belongs to the worker-classification skill in Anthropic's employment-legal plugin (claude-for-legal repository). When a user says "proceed anyway" for an arrangement that already exists, Claude is told to prepend it to every output of the skill for that session. It states that the output is not a remediation plan, does not scope existing back-pay, penalty or payroll-tax exposure, and does not substitute for a reclassification-risk assessment. The consequential-action gate then requires an attorney's yes before the analysis is treated as reliable.